A record label coordinates a tour with an outside promoter in a Slack channel that both companies share. Claude is off there, yet the label's developer finds the channel listed by the Claude Tag API, carrying a guest policy she never wrote.

Under Claude Tag read-only mode, adding Claude to a channel in Slack can normally set that channel up, unless Claude is off there. Slack Connect channels, meaning channels shared with another organization, are the exception. Adding Claude can set one up even where Claude is off, if Claude can't confirm that a full member of her organization added it. The channel then stores the guest policy `restrict`.

A shared channel showing `restrict` for `guest_policy` fits this case. The Claude Tag API is in beta and is available to Claude Enterprise organizations only.